**Q: Is there a way to pull audit logs for our Claude Platform organization through code?**

Yes. On March 30, 2026, Anthropic announced that the Compliance API was available on the Claude Platform. It gives admins programmatic access to audit logs across their Claude Platform organization. An audit log here is a record of security-relevant events, such as someone logging in or an API key being created. "Programmatic" means an admin can retrieve those records by calling an API instead of depending on a manual export.